**Q: If I tell Claude for Manufacturing "freshness and the rankings, skip OEE this time", I'll still only get the 150-word summary, won't I?**

You won't. The plugin's shared reply rules apply the short summary to the whole report only. A request that picks some sections or skips some, like yours, is answered in the reply in full, in report order. The same holds for a question, a record you asked to see, or text to paste. The skill may still save the report page as well. Documents that someone signs or sends are never reduced to a summary: quotes, NCRs (nonconformance reports), 8Ds, RFQ (request for quotation) packages and email drafts are always printed in full.